Zero drops: that was the result a podcast show-notes tool got from its nightly check of whether Claude's earlier reasoning carries over between turns. The check sent only the opening message of each episode draft.

That run tested nothing. Under preserved thinking on the Claude API, the prefix check asks whether the conversation before a replayed `thinking` block is unchanged, so it needs a replayed block to examine. Three kinds of sample lack one: the first request of any conversation replays nothing, a short turn may come back with no thinking block, and a harness that strips thinking leaves nothing to check.

Read the count of replayed thinking blocks before the count of drops, on every run. If nothing was replayed, rebuild the sample from later turns whose history includes thinking blocks.